An attorney facing a brief deadline has a complete table of events but needs the facts told as a story, in order, without the minor material.

The statement-of-facts (SoF) variant of the chronology skill, in the litigation-legal plugin of Anthropic's claude-for-legal repository, is built for that. It is produced on request, with `--format=sof`. The skill tags events as 🔴 Key, 🟡 Relevant or ⚪ Background, and this variant filters to 🔴 and relevant 🟡 events only. Background events stay out, since that tier is defined as not going in the brief.

The remaining events are presented as prose in chronological narrative order, forming the skeleton for a brief's fact section. Each paragraph covers one event or one tightly linked cluster and carries record citations. The significance tags behind the filter are first-pass reads, so counsel should verify them before using the text in the brief.